**What Claude sees of a crawl that outlasts the summary**

An SEO auditing tool launches a site crawl as an async tool call, which can return results in several `tool_result` blocks. Midway through the crawl, threshold compaction on the Claude API (beta header `compact-2026-01-12`) writes a `compaction` block. The developer keeps the original messages ahead of the block, as a running call requires, and wonders whether the crawl stays visible and what all that text costs in context.

Claude still receives the crawl call and its latest result. The call goes on accepting later results, and this holds whether the block contains a summary or not.

Token counting depends on the summary. If the block has one, only the call and its latest result, out of all the retained messages, count toward input tokens. The rest of the old conversation travels in the request without being counted.